**Q: There are four commands in commerce-builder and I'm not sure where to begin. What order does Anthropic suggest?**

The README of commerce-builder, the Claude Code plugin in the anthropics/commerce-agents repository, lays out four steps:

1. Run `/scaffold-commerce-agent`, then wire the backend methods it stubbed. With an agent already running, use `/review-commerce-agent` and the rows it converts.
2. Run `/add-commerce-flow` for each flow in your v1 index.
3. Run `/author-commerce-evals`, and re-record after every prompt, skill, or runtime change.
4. Deploy per the repository's `docs/deployment.md`.

The first step is the only one that differs between a new agent and an existing one.